`/ship`, the Claude Code command that can commit your work and open a pull request, checks for secrets by file name only, such as `.env`. It doesn't check what a file contains, so look inside your files for secrets before you run it. A deny rule doesn't help here: a rule such as `Read(./notes.txt)` doesn't keep that file out of the commit.